Once a turn in a cloud-sandbox Claude Managed Agents (beta) session has finished, the developer collects the agent's output files by iterating over the session's file list, skipping entries that cannot be downloaded, and reading the rest. The TypeScript SDK (version 0.88.0 and up of `@anthropic-ai/sdk`) handles this with `client.beta.files.list` and `client.beta.files.download`, and reports each file's name and size as `f.filename` and `f.size_bytes`:

```ts
for await (const f of client.beta.files.list({
  scope_id: session.id,
  betas: ["managed-agents-2026-04-01"],
})) {
  if (!f.downloadable) continue;
  const resp = await client.beta.files.download(f.id);
  const text = await resp.text();
  console.log(f.filename, f.size_bytes, text);
}
```